While trying out Claude apps gateway, Lucia kept its sensitive values in a text file on her workstation. Now she is moving the gateway into her startup's AWS account and wants to know which values need a proper home and where that should be.

The AWS example deployment of Claude apps gateway puts them in AWS Secrets Manager, and the gateway reads them from there. There are three secrets:

* the JWT signing key (JWT stands for JSON Web Token)
* the OIDC client secret, for OpenID Connect sign-in against the identity provider
* the Postgres URL, which points at the Amazon RDS for PostgreSQL store

With Amazon Bedrock as the model upstream, no model credential is among them, because the gateway forwards requests to Bedrock using its IAM role.